Noor is writing the token handler for a CRM connector so that sales teams get connected from Claude without a consent screen. Her handler parses only JSON, and her gateway forwards `/token` to a newer path with a redirect. Neither choice fits the request that Claude makes.

In Enterprise Managed Auth (Claude Team and Enterprise plans), Claude sends a form-encoded `POST` to the token endpoint and doesn't follow redirects. The `assertion` field carries the identity assertion, a signed JWT that the authorization server validates before returning an access token. This example leaves out client authentication:

```http
POST /token HTTP/1.1
Host: auth.example.com
Content-Type: application/x-www-form-urlencoded

grant_type=urn:ietf:params:oauth:grant-type:jwt-bearer
&assertion=eyJhbGciOi...
&client_id=your-registered-client-id
&scope=read%20write
&resource=https://mcp.example.com
```

Noor adds form parsing and publishes the final address as `token_endpoint`, so that it answers the request directly.